For a small weather-alert plugin, the author chose to post requests to the Claude API with a general-purpose PHP HTTP library and skip the Anthropic SDK. The plugin's host application uses OpenTelemetry, and the author would like Claude API spans tied to the trace of the alert being composed.

Adopting the Anthropic PHP SDK is not required for that link. When a request goes out over raw HTTP or through another client, the code injects the trace context of the active span into the request headers. A span is a timed record of an operation, and its trace context identifies where it sits in a trace. One call performs the injection:

```php
use OpenTelemetry\API\Trace\Propagation\TraceContextPropagator;

TraceContextPropagator::getInstance()->inject($headers);
```

`$headers` holds the outgoing request's headers. The plugin runs this line while its alert span is active, then sends the request with those headers.